Users of a chess-coaching app get a dropdown for picking the model at any point in a lesson. A student works through a long endgame analysis on Claude Fable 5.2, flips the dropdown to Claude Fable 5.1, and the app resends the whole conversation. The developer assumes that all the earlier deliberation travels along with it.

That assumption doesn't hold. Claude Fable 5.2 always uses adaptive thinking, and its reasoning is carried in thinking blocks within its assistant turns. Most other models can't read the thinking blocks that Claude Fable 5.2 produces, so changing models mid-conversation can lose the reasoning done so far. A switch back to Claude Fable 5.1 drops those blocks without an error, which means failed-request monitoring won't reveal the loss.

Before offering Claude Fable 5.2 in the dropdown, the developer should confirm which model switches keep its reasoning and which don't.